After writing a handler meant to stop retired price lists from being uploaded to Claude, a furniture wholesaler's developer asks the administrator to click **Test connection**. The test succeeds, yet the upload handler never runs.

Nothing is broken. In Inference hooks (Claude Enterprise only), uploads reach the AI security server as file frames, and **Test connection** doesn't send one. File checks are in beta, and only organizations with **Check files** on receive file frames, so that setting is the first thing to confirm.

With it on, when a member uploads a file that a file check covers, Anthropic sends the frame before the file is stored or reaches Claude. It goes to the same endpoint as prompt and tool call frames, with the same headers and signature, so the existing signature verification applies. One verdict decides that upload. To exercise the handler, the developer uploads a covered file.